An engineer got a temporary bump to her cap through automatic approval, and her admin, Miriam Nair, wants to know how editing that limit affects the bump. For a Claude Enterprise member's per-user limit, the read-only `auto_raise` field tracks such a raise, which Anthropic later reverts. Writing the same amount leaves the raise in place, and the limit still reverts.

Setting a different amount before the revert, through the Claude API or in claude.ai, ends the raise for good: `auto_raise` becomes `null` and the limit is not reverted, even if a later write sets the raised amount again. So if Miriam changes `"50000"` to `"60000"`, the limit stays there. A later period's automatic approval can still start a new raise on the same limit.